The bucket policy that Terraform creates for a Claude Enterprise Frontier Safeguards (EFS) Amazon S3 bucket turns away any IAM role whose name begins with `anthropic-efs-`. One group is exempt: roles in the bucket's own AWS account that have no path and whose names start with `anthropic-efs-`, then the setup's 20-character digest, then a hyphen. The digest is made from `organization_id`, `user_profile_id` and `bucket_name`. Any role of yours that must reach the bucket, including the one running Terraform, should have `anthropic-efs-` in neither its name nor its path.